A research assistant is writing a short internal guide for colleagues who study recorded lectures. She needs the exact set of actions that Aviary Inc.'s video plugin makes available in Claude, so the guide uses the right names.

The plugin is Cloudglue, listed in the Claude marketplace for analyzing, searching, and extracting structured data from video collections. It provides ten tools:

```
list_collections
list_videos
describe_video
extract_video_entities
get_video_metadata
retrieve_summaries
search_video_moments
search_video_summaries
segment_video_camera_shots
segment_video_chapters
```

Sorted by the first word of each name, there are two list tools, two search tools and two segment tools. The remaining four begin with describe, extract, get and retrieve: `describe_video`, `extract_video_entities`, `get_video_metadata` and `retrieve_summaries`. She can copy these ten names into her guide as they appear on the Cloudglue listing.